**Q: Can a spare Windows server run the worker for a self-hosted Claude Managed Agents environment? If not, what does the host need?**

Windows is not a supported host. The prebuilt workers that serve a `self_hosted` environment in Claude Managed Agents (beta) require Linux or macOS. This applies to the `ant` CLI worker and to the SDK workers.

The host also needs Bash at the exact path `/bin/bash`. The worker's `bash` tool executes that path directly and never searches `PATH`, so a Bash binary installed in another directory does not count, even if typing `bash` in a shell finds it. Check the path itself before deploying:

```bash
test -x /bin/bash && echo "bash is in place"
```